**Q: After bringing a Claude Code session from the web into my terminal, do I still need to set the upstream branch by hand?**

No, that step became automatic. Moving a session from Claude Code on the web to the CLI is called teleporting, and Claude Code 2.0.41 (November 14, 2025) made teleporting a session from the web set the upstream branch automatically. Web-to-CLI teleport itself had arrived earlier, in 2.0.24 (October 20, 2025). Version 2.0.41 included a second git-related change as well: it allowed more safe git commands to run without approval. That change covered safe commands only and was not a blanket approval for every git command.